**Do Claude Managed Agents webhooks only report on sessions, or can they tell me about vaults too?**

Vaults are covered as well. Webhook support arrived for Claude Managed Agents, Anthropic's managed harness for running Claude as an autonomous agent, on May 6, 2026. The webhook event types included both session lifecycle events and vault lifecycle events.

The same release contained a second change for vaults, which hold the credentials that agents authenticate with: background refresh became supported for vault credentials of the `mcp_oauth` type. That was the only credential type the announcement named for background refresh. If your agent stores an `mcp_oauth` credential in a vault, both May 6 additions apply to it: refresh in the background, and webhook events about the vault's lifecycle.